# Troubleshooting a /manager-review skill in Claude Cowork

These entries apply to a custom `/manager-review` skill, which Claude builds from performance documents in a local working folder such as `People/perf-cycle`.

**The skill still reflects last cycle's framework.**
Claude built the skill from the documents that were in the folder at the time. After you replace the framework, rating definitions or template, ask Claude to update the skill.

**The scheduled refresh couldn't use the folder.**
A scheduled task runs at a set time, for example every Monday at 9am, and is created by asking Claude or by opening Scheduled in the sidebar. When the task depends on a folder on your computer, Claude can reach it only if the computer is on and awake and the Claude desktop app is open. Check all three conditions.

**The scheduled task produced no update or kickoff note.**
If the task was worded conditionally ("if new cycle files are in People/perf-cycle"), it drafts the skill update and the manager kickoff note when new cycle files are present. Confirm that they were added to that folder.

**The draft doesn't sound like your company.**
Put an example you like in the working folder. Claude follows its structure and voice.

**You can't tell which parts of the draft need checking.**
Add "flag anything you're not confident about" to the prompt, then begin your review with what Claude flags.

**Rating language is quoted awkwardly, or the template is filled in wrong.**
A first version is expected to need changes. Describe them, send a request like the one below, and save the updated skill.

```text
Edit the /manager-review skill with my feedback.
```